Some files that hold credentials are not covered by the protected locations that Claude Desktop on third-party (3P) blocks in the Claude tab. The app does block places such as `~/.ssh` there, but the blocked set is incomplete as far as credentials go. Apart from those protected locations, whatever the user's OS account can reach inside the folder is open to the agent for reading and writing when that folder is an attached read/write workspace folder.